**`text`, `tool_use`, `tool_result`, `attachment`: block types at a glance**

Four content block types are documented for `messages` in Inference hooks, a feature available only to Claude Enterprise organizations:

| `type` | Fields |
| --- | --- |
| `text` | `text` |
| `tool_use` | `id`, `tool_name`, `input`, and `tool_info` on tool call frames only |
| `tool_result` | `content`, `is_error`, `tool_name`, `tool_use_id` |
| `attachment` | `file_name`, `media_type`, `size_bytes`, `text` |

Other types may be added, and a server must not reject a request for containing one.